**Q: Quick check: a geometry estimate read from the customer's own STEP file can still be quoted in claude-for-manufacturing, just with a caveat internally?**

That's right. In the claude-for-manufacturing plugin's geometry estimate contract, an estimate whose `origin` is `customer_step` comes from a 3D file the customer supplied, which is imported and read rather than generated. The `quote-build` skill proceeds with such an estimate after Gate 3, the point at which the estimator rules on it. The caveat goes on the internal sheet, which says that the STEP import is unverified or, where the file was read as text, that the text read of it is unverified.